**Q: We reach Claude through several clouds and I'm building a cost model. Is the 1.1x price for US-only inference the same everywhere, including Bedrock?**

No, it depends on who operates the platform. The 1.1x rate for `inference_geo: "us"` on Claude 4.6 and later models applies on:

- the first-party Claude API
- Claude Platform on AWS
- Claude Models on Google Cloud (Anthropic managed)

The partner-operated platforms, Amazon Bedrock and Claude Models on Google Cloud (Google managed), have their own regional pricing instead. On those two, the endpoint URL or inference profile determines the inference region, so `inference_geo` is not applicable. Watch the names when you build the model: Claude Platform on AWS and Amazon Bedrock fall in different groups, as do the two Google Cloud offerings.